Agent-driven polling is the problem that SEP-1686 (created 2025-10-20) found in splitting a long-running Model Context Protocol (MCP) tool into separate start, status and result tools. Tools are generally expected to be orchestrated by an agent, so the agent becomes responsible for checking on the work. The proposal judged this unnecessarily expensive and inconsistent: prompt engineering is needed to steer the agent to poll at all, and the application cannot know whether the agent will follow the server's specific contract.